Python, TypeScript and Go are the SDKs that include an accumulator helper for Claude Managed Agents live previews. The helper implements accumulate-and-reconcile: gathering `event_delta` text while the model generates, then giving way to the buffered `agent.message` once it arrives. No such helper ships with the remaining SDKs, where developers code the same pattern themselves using the event types generated for their language.